**Editor initialization, the first implementation step**

Initializing the editor is where an implementation of the Claude API text editor tool (`str_replace_based_edit_tool`) begins. In this step the developer creates helper functions for file operations such as reading, writing and modifying files. The tool runs in the developer's own environment, so application code does the file work behind Claude's `view`, `str_replace`, `create` and `insert` commands. The same step is the moment to consider backup functionality, which makes it possible to recover from mistakes.